# Worked example: choosing which of three workspaces gets the key

An organization on Claude Platform runs under legacy zero data retention (Legacy ZDR), meaning Anthropic doesn't store its prompts or responses. It has three workspaces: the default workspace, one for a support chatbot, and one for a reporting pipeline. The team has decided to start using a customer-managed encryption key (CMEK) with the reporting pipeline.

**Is the reporting workspace eligible?** It isn't yet. A key attaches only to a workspace with Standard data retention (30 days) or to one that uses Enterprise Frontier Safeguards (EFS, in beta). The reporting workspace has neither, so the team plans to switch it to Standard data retention.

**What happens to the chatbot workspace?** It keeps Legacy ZDR. The switch applies only to the workspace being changed, and the organization's other workspaces stay as they were.

**Could the default workspace take the key instead?** It could, with a wider consequence. Once a key is attached to the default workspace, retention can't be turned off there, even for requests from people who didn't choose a workspace. The team leaves it alone.

**Where does the change happen?** It happens in the attach step of CMEK setup. There the team switches the reporting workspace to Standard data retention, attaches the key, and accepts the data retention terms.

**What if the team changes its mind next quarter?** The reporting workspace can't go back, because retention can't be turned off after a key is attached. The team would create a new workspace that doesn't retain data and move the pipeline's traffic to it.

The result is one workspace with CMEK and 30-day retention, and two workspaces still on Legacy ZDR.